**Thousands of Claude user profiles. Need only the banned or restricted ones. Do I fetch each?**

No. List your profiles with the `enforcement_status[]` filter, which finds the ones that have an open restriction or ban. Anthropic added the filter on October 21, 2026, the day after it launched user profiles, the feature that tells Anthropic which end customer each Claude API request is for (the `/v1/user_profiles` endpoints).

That same update added two fields to user profiles, `enforcement_status` and `enforcement_actions`. They show whether Anthropic has restricted or banned the end customer. Use the filter to find the affected customers across your whole list, and read the two fields when you are looking at one customer's profile.